The `File` field of `anthropic.FileUploadParams` carries the content of an upload to the Claude Files API in the Claude API Go SDK (1.65.0 or later, no beta header). It takes an `io.Reader`. To attach a filename and a content type for the multipart encoding, wrap the reader with `anthropic.File()`, whose arguments are the reader, the filename and the content type, in that order.

```go
params := anthropic.FileUploadParams{
    File: anthropic.File(f, "upload_me.txt", "text/plain"),
}
meta, err := client.Files.Upload(ctx, params)
```

In this snippet `f` is the reader, such as a file returned by `os.Open`.